**Vector database**

A vector database is a specialized database optimized for storing, comparing and searching through long lists of numbers, such as embeddings. In a retrieval-augmented generation (RAG) pipeline for Claude, each chunk of a document is converted into an embedding and normalized, meaning scaled to a magnitude of 1.0. The pipeline's third step places these normalized chunk embeddings in the vector database, where they can later be searched when a user submits a query.